**UploadFile and DownloadFile as a pair**

UploadFile and DownloadFile are the two Claude Files API operations that move file data, one in each direction. UploadFile sends a file to the platform, and DownloadFile returns a file's content given its `file_id`.

```
POST /v1/files                      UploadFile
GET  /v1/files/{file_id}/content    DownloadFile
```

The upload targets the base path, whereas the download names a specific file and ends in `/content`. Neither request needs a beta header, as the Files API is out of beta.